Lucia runs a small travel site and is describing her first function, a weather lookup, so an AI application can find and call it. She is unsure which fields she has to fill in and which she can skip.

A tool definition in the Model Context Protocol (MCP), specification version 2026-07-28, includes `name`, the tool's unique identifier, and `inputSchema`, a JSON Schema for the parameters it expects. Five fields are optional: `title` (a display name for people), `description` (what the tool does), `icons` (an array for user interfaces), `outputSchema` (a JSON Schema for the output's structure) and `annotations` (properties about the tool's behavior).

Lucia adds a title and description and leaves out the rest:

```json
{
  "name": "get_weather",
  "title": "Weather Information Provider",
  "description": "Get current weather information for a location",
  "inputSchema": {
    "type": "object",
    "properties": { "location": { "type": "string" } },
    "required": ["location"]
  }
}
```